One set of zero data retention terms serves two Claude Platform features: qualified eligibility, restrictions for Covered Models, no storage of prompts or Claude's outputs, and caching of nothing but the JSON schema (24 hours at most from its last use). The terms carry over because the grammar pipeline is shared. They belong to structured outputs, which returns validated JSON, and extend to tools marked `strict: true`, the feature called strict tool use.